While assembling a request in an HTTP testing tool, an integration consultant named Ines wonders which headers to add when she asks the Claude API where a client's federation rule is enabled, and whether leaving out a version is allowed.

The List Federation Rule Workspaces endpoint accepts an `anthropic-version` header. It is a string and it is optional. Anthropic's example request sets it to `2026-10-21`:

```bash
curl https://api.anthropic.com/v1/organizations/federation_rules/$FEDERATION_RULE_ID/workspaces \
    -H 'anthropic-version: 2026-10-21' \
    -H "Authorization: Bearer $ANTHROPIC_API_KEY"
```

Ines can copy that header line into her tool. The credential, unlike the version header, is required: it must be an OAuth access token with the `org:admin` scope, and Admin API keys are not accepted.